Beyond setting values, Claude Tag read-only mode reaches channels and workspaces. With it enabled, a person is refused when setting up a channel or removing one in claude.ai's administrative settings, and also when disconnecting a Slack workspace in claude.ai. These blocks are subject to the exceptions in the Claude Tag read-only mode rules. The mode is an organization setting tied to the Claude Tag API, a beta that only Claude Enterprise organizations can use.